**`hook needs quotes around a path with a space`**

```text
Stop hook needs quotes around a path with a space (check.py)
```

Claude Code shows this notification in the conversation view when a hook's script didn't run because its path contains a space and isn't quoted. The hook involved is an `asyncRewake` hook in shell form. Its `command` has an interpreter such as `python3` followed by an unquoted path placeholder, and that placeholder resolved to a path with a space. The first word is the hook's event name (`Stop` here), and the parentheses hold the script's name (`check.py` here).